The task for a real-estate reporting agent was clear: read the listings spreadsheet, pull comparable sales, and post a summary to the team's tracker. Halfway through, the agent found no spreadsheet, tried a few dead ends and quit.

This is how a missing resource shows up in Claude Managed Agents. A session (one run of an agent) that lacks a tool, credential, data mount or context discovers the gap mid-run, then flails and gives up. The remedy is to reconcile the task against its resources before creating the session:

1. Every action maps to a configured tool or MCP server. Here, that covers reading, fetching sales and posting.
2. Every MCP server has a credential in a vault, the store attached to sessions via `vault_ids`.
3. Every referenced file is mounted and every referenced host is reachable, including the spreadsheet.